A game developer has been reading long columns of balance numbers in the terminal. He imagines a page with a sortable table and a small chart, but doubts that Claude Code can produce anything so custom.

An artifact fits. It is a live, interactive web page that Claude Code publishes from the session to a private URL on claude.ai, available on Pro, Max, Ultra, Team, and Enterprise plans. Because an artifact is a web page, anything that can be expressed in HTML, CSS, and inline JavaScript is in scope.

He names the feature or describes the visual output in plain language:

```text
Make an artifact with a sortable table and a chart of these balance numbers.
```

An internal tool that needs a backend is the exception; that belongs on his own infrastructure.